**`enable_zapier_action` is not a menu**

`enable_zapier_action`, the Zapier MCP tool for turning on an app's actions, carries a warning in the build-connector skill of Anthropic's small-business plugin: "Enabling does not behave like a menu." A call with no action named turns on every action the app has, including delete, send-email and raw API request. Naming an action doesn't fully contain it either, because enabling one action can switch on a related bundle. Asking for one "find" action may enable four.